Before each release, a museum's audio-guide team runs a check that starts a session and passes if no error returns. It passed last week even though the collection database token had a typo in it.

The check tests less than the team thought. In Claude Managed Agents (beta), creating a session validates neither connectivity to MCP (Model Context Protocol) servers nor their credentials. What it does enforce is different:

- Each declared server's host is checked against the environment's networking. Under `limited` networking, a host that is not allowed causes a 400 error.
- Creation also fails for an agent with MCP servers when the organization has turned off the MCP connector.

A bad token or a downed server lets the session start anyway. To catch those, the release check should watch the session's events for `session.error`, which names the affected server in `mcp_server_name`.